**MCP authorization extensions**

MCP authorization extensions are official additions to the Model Context Protocol (MCP) that provide authorization capabilities the core specification does not include. Each one targets specific real-world scenarios in which the standard OAuth 2.0 authorization code flow is not the right fit. They are supplementary mechanisms, so the core MCP authorization framework still handles the common case of a user granting access interactively.